An engineering lead is writing a short onboarding note for new hires about a memory add-on the team has started using with Claude. She needs an accurate list of the guides it bundles and the commands a person can type.

The Kemory Plugin, which offers persistent cross-session memory via Kemory, includes two skills and two commands. The `kemory` skill covers how to use Kemory persistent memory well, and the `kemory-setup` skill handles getting connected after installation and diagnosing faults. The commands are these:

```
/login
/status
```

`/login` signs a user in to Kemory in the browser, and `/status` checks whether Kemory is actually working. Her note can therefore list four named items from the plugin's Claude marketplace page: `kemory`, `kemory-setup`, `/login` and `/status`.